**Where does the error go when a worker can't mount a memory store? I searched the session's events and found nothing.**

It goes to the worker's log. In Managed Agents (beta), if a self-hosted worker cannot mount a memory store at the moment it claims a session, it does two things: it writes the failure to its own log, and it fails the work item. The session emits no error event, which is why your search came up empty, and it stays idle. To learn the reason for the failure, read the log of the worker that claimed the session.